A developer tuning a Claude-powered invoice-extraction tool tells her teammate that prompt version three is best. He asks for the numbers, and half of them exist only in a chat session she has since closed.

The hill-climbing workflow in the Claude API skill (`/claude-api hillclimb`) is designed to prevent this. Hill-climbing means running a fixed eval, changing the app, and rerunning. Each attempt is a variant, stored in a `vN/` folder inside the flow directory, `.claude/hillclimb/<flow>/`.

Before a winner is recommended, every metric behind the choice has to appear in three places: on the result rows, in the status table, and in the report. Her teammate should be able to open `report.html`, `narrative.md` and the `vN/` files and verify each number himself, without any chat history.